Consider a Claude Managed Agents session whose final event lands in both the `events.list()` history and the buffered live stream. The history pass marks it seen. If the TypeScript stream loop then starts with this line, the event is skipped and the client waits indefinitely:

```ts
if (seenEventIds.has(event.id)) continue // wrong: also skips the terminal checks
```

The fix narrows what deduplication controls. Only the application's `handle()` call depends on whether an ID is new, while the tests for `session.status_terminated` and for `session.status_idle` with a stop reason other than `requires_action` run on already-seen events as well.